Skills are reusable, encoded workflows that teach Claude how to complete specific tasks in a repeatable way. Anthropic's guide for the legal industry says they are best used for work that follows a standard format. It gives two examples: an NDA (non-disclosure agreement) review skill that captures the firm's playbook and fallback positions, and a citation skill that enforces Bluebook or local format.